**I've used Claude for short reports, but this year's annual report is around 40 pages across several programs. One giant prompt, or break it up?**

Build it in stages. For a complex report of that size, send Claude one request at a time:

1. "Analyze the data and create an executive summary with key metrics."
2. "Now develop the program outcome sections with visualizations."
3. "Add the financial overview and forward-looking goals."

Review the executive summary before asking for the outcome sections. Staged development gives you checkpoints, so if Claude's direction isn't what you want, you can redirect it before investing in full execution of the whole report.